**Alerting on empty summaries from Claude Sonnet 5.6**

*Our monitoring flags any Claude API response where the thinking text is empty, since we always request `"summarized"`. It fires on Claude Sonnet 5.6 now and then. Is the alert catching real failures?*

Not necessarily. Claude Sonnet 5.6 and Claude Opus 5.6 can return an empty thinking block even when `display` in the `thinking` parameter is `"summarized"`, and this can happen in a response that ends normally. Empty text alone doesn't prove that anything went wrong.

The stop reason is the field to inspect. It tells you whether a refusal or the output limit (a `stop_reason` of `max_tokens`) cut the reasoning off. Have the alert read the stop reason, so that it separates those cases from responses that simply finished.